A help desk technician gets a screenshot from a backend developer whose remote work stalled this morning. Claude Desktop shows `Claude Code on <host> couldn't sign in to your model provider` for an SSH remote session on the team's build server.

That card means one of two things: Claude Code got no working credentials from the AWS or Google sign-in on the host, or the provider refused the request. Earlier versions of Claude Desktop end the title with `to AWS` instead. The repair happens on the host:

1. In a terminal on the host, check that the AWS profile or the Google credentials file exists and has permission for the provider.
2. Sign in to AWS or Google on the host again.
3. Have the developer select **Try again** in Claude Desktop.